Deciding whether a device is significant risk (SR) or non-significant risk (NSR), and getting guidance on trial design, are the two needs grouped as "IDE/Clinical" in the device research of Anthropic's Clinical Trial Protocol skill (anthropics/healthcare). For trial design, the skill sends Claude to the FDA's Clinical Trials Overview page at https://www.fda.gov/medical-devices/device-advice-comprehensive-regulatory-assistance/clinical-trials-and-human-subject-protection. For the SR/NSR determination, it names 21 CFR 812.